Does your program read members, invites, or custom roles? If so, moving it to a cross-organization admin key under Centralized Management also means creating a `read:members` key in every organization. The new key on admin.claude.com takes `read:rbac_groups`, `read:compliance_org_data`, `read:compliance_user_data`, and `read:compliance_activities`. Together these four are what you select when the key being replaced holds the `read:org_audit` scope.